A vendor issued Rafael's team a fresh API key, and an older test key is still sitting in Claude's settings. He is considering deleting the whole integration and rebuilding it.

Claude Tag handles this per credential. Rafael selects the connector on the **Claude's connectors** tab, finds the credential's row in the **Access from** table, and opens its **⋮** menu. **Edit** changes the credential's name or hosts, **Rotate secret** is offered only where the credential type supports it, and **Remove credential** removes that one credential.

The old test key's menu has no **Remove credential**, and the **Set by** column shows why. It reads **Here** for a credential added directly, and it names a bundle (a group of access on the **Bundles** tab) when a bundle holds the credential. The test key's row names a bundle, so Rafael removes the key on that bundle's page.